An ad platform's claimed conversions, a CRM's record of leads received and Mailchimp's attributed revenue are separate accounts of marketing results, and the ad and CRM counts seldom match. Rather than treating the mismatch as an error or choosing whichever looks best, Claude is instructed to show each figure and state the gap. Email revenue stays labeled as Mailchimp's claim for that channel, with no blending into one total. The growth-pulse skill in Anthropic's Small Business plugin calls this principle "attribution honesty."